A team behind a recipe-planning agent has standardized on newer Claude models. Their internal wiki carries a months-old list of which models work with which research-preview features, and one engineer has been holding off on a trial because the team's models were missing from that list.

If the trial concerns Dreams, a Claude Platform feature in research preview, the list needs an update. On October 1, 2026, Dreams gained support for three more models:

- Claude Opus 5.5
- Claude Fable 5.1
- Claude Sonnet 5.5

A team that runs on Claude Sonnet 5.5, Claude Opus 5.5, or Claude Fable 5.1 can therefore pick that same model for Dreams. The October 1 change added model support, and Dreams was still labeled a research preview at that date, which the wiki entry should note beside the three names.